Where do stored Claude prompts and responses go if an organization wants them in its own cloud account? Keeping them there is the job of Enterprise Frontier Safeguards, abbreviated EFS. Two conditions come with it. EFS is a beta, and it's offered under the organization's agreement with Anthropic, such as the Service Specific Terms, the Commercial Terms of Service, and the Internal use only terms.